**Q: Does the rate limit data in the Python Agent SDK say anything about pay-as-you-go overage, or only the main limit?**

It covers overage too. `RateLimitInfo`, the state object carried by a `RateLimitEvent` in the Python Agent SDK (`claude-agent-sdk`), has three optional overage fields, each defaulting to `None`:

- `overage_status` is the status of pay-as-you-go overage usage, if applicable. It is a `RateLimitStatus`, so it is `"allowed"`, `"allowed_warning"`, or `"rejected"`.
- `overage_resets_at` is the Unix timestamp when the overage window resets.
- `overage_disabled_reason` is a string explaining why overage is unavailable, if status is `"rejected"`.

These are separate from the `status` and `resets_at` fields on the same object, which give the current status and the reset time of the rate limit window.